Explode/Particle Burst, a concept in Anthropic's slack-gif-creator skill for Slack GIFs, creates particles that radiate outward. The particles are generated with random angles and velocities. Each one then has its position updated by its velocity components `vx` and `vy`, and gravity is added to the vertical velocity:

```python
x += vx
y += vy
vy += gravity_constant
```

Over time the particles fade out as their alpha is reduced.